**Does thinking with `budget_tokens` get streamed and billed differently from adaptive thinking on the Claude API? I'm writing one parser for both.**

One parser is enough. Extended thinking, which uses thinking type `"enabled"` and a fixed `budget_tokens` amount, follows the same rules as adaptive thinking for its thinking blocks, their display, streaming and billing. The difference lies in status and purpose. Extended thinking is deprecated, and it exists for earlier Claude models where adaptive thinking isn't available. Keep your budget code path for those models only. Any request that sets `budget_tokens` on a model with adaptive thinking should move to adaptive thinking plus effort, which is the migration path Claude Platform gives.